**Quora Ads Optimizer - Automations.app: An Overview**

Quora Ads Optimizer - Automations.app is a plugin in the Claude marketplace. Its maker is Automations.app, and its subject is advertising through Quora Ads. The listing describes it as a set of Quora Ads skills for "question, topic and keyword targeting, Promoted Answers, creative, bidding, conversion tracking, attribution, reporting, and campaign optimization."

In the marketplace, the plugin is filed under two categories, Marketing and APIs. It carries the Verified developer tier. Verified plugins come from developers whose identity Anthropic has verified, so the label is a statement about who the developer is.

The plugin's contents are organized as skills, each a named component that handles one kind of advertising task. Six are included, and every name begins with the prefix `quora-ads-`:

1. `quora-ads-account-review`
2. `quora-ads-bidding-pacing`
3. `quora-ads-campaign-plan`
4. `quora-ads-contextual-targeting`
5. `quora-ads-conversion-measurement`
6. `quora-ads-creative-brief`

Several of these names line up with areas in the plugin's description. Bidding appears in `quora-ads-bidding-pacing`, creative work in `quora-ads-creative-brief`, and targeting by question, topic and keyword in `quora-ads-contextual-targeting`. Conversion tracking and attribution correspond to `quora-ads-conversion-measurement`. The remaining two names refer to reviewing an account and planning a campaign. Promoted Answers and reporting are part of the plugin's stated scope, although neither term appears in any of the six skill names.